Why does one call come back with an untouched body while a nearly identical call comes back fully parsed? A developer at a plant-care app hit this question after copying two snippets for reading HTTP headers with the Anthropic TypeScript SDK. One ended in `.asResponse()`, the other in `.withResponse()`.

Both expose the raw `fetch()` `Response`, and they differ in what happens to the body. `.asResponse()` resolves as soon as the headers of a successful response arrive and never reads the body, which leaves room for custom parsing or streaming logic. `.withResponse()` reads and parses the body first, then resolves with the parsed `data` and the raw `response`.

One exception applies to `.withResponse()`. With `stream: true` or a file download, nothing is consumed in advance: `data` is the unread stream or `Response`. The plant-care app only wanted ordinary watering advice plus a header, so `.withResponse()` suited it.